**User-writable managed locations for Claude Code on WSL**

Administrators deploying Claude Code policy to WSL should know that the HKCU registry isn't the only managed location a user can modify. The directory that holds file-based managed settings inside WSL, `/etc/claude-code`, can be written by the user as well. For the question of when the managed documents on the Windows side rank above that directory, the setting to look at is `wslInheritsWindowsSettings`.